A helper function shared between organization and workspace rate limit lookups on Claude Platform can't send the same query parameters to both. Asking the Rate Limits API for only the entry that holds a model such as `claude-opus-5-6` is possible at the organization level, through `/v1/organizations/rate_limits`. Requests to `/v1/organizations/workspaces/{workspace_id}/rate_limits` must go without that filter, since the workspace endpoint doesn't take it. The organization-only parameter is named `model`.